Claude Code 2.1.280 is the minimum version, and Python 3.7 or later must be on the PATH under the name `python3` or `python`, without extra packages, for anyone who wants the multi-agent `siege` skill. Those are the requirements for Anthropic's plugin for hard mathematics problems, math-proof. With them in place, the user adds the plugin by entering the following in Claude Code:

```
/plugin install math-proof@claude-plugins-official
```